A static image with some randomness added is not what Claude is asked to aim for when making art with code. The aim is a living algorithm, a principle named "pure generative art". Beauty is expected to come from executing the algorithm, with every run unique, which is the "process over product" principle. Ideas are carried by mathematical relationships, forces and behaviors instead of static composition, under the heading "parametric expression". All three belong to the essential principles of the algorithmic-art skill in Anthropic's anthropics/skills GitHub repository.